**Q: I'm fairly new to the Anthropic C# SDK. When a call fails, is there a structured way to get the error code and request ID out of the exception?**

There is, starting with version 13.5.0 (2026-11-04). That release added exception classes for HTTP statuses and API error codes. It gave `AnthropicServiceException` five properties: `Body`, `Type`, `ApiMessage`, `ErrorCode` and `Details`. It also added `RequestID` and `WorkspaceID` to `AnthropicApiException`.

```csharp
static void Log(AnthropicServiceException e) =>
    Console.WriteLine($"{e.ErrorCode}: {e.ApiMessage}");

static void LogIds(AnthropicApiException e) =>
    Console.WriteLine($"{e.RequestID} {e.WorkspaceID}");
```

Version 13.5.0 also brought error details types, new error type values and an `ids` filter for listing workspaces. If these properties are missing in your project, check whether your package is older than 13.5.0.